**Q: I've run alerting for years and don't want an agent touching existing rules. Even with write access enabled, the On-Call Kit can only add rules, yes?**

Yes. The `ONCALL.md` policy in Anthropic's On-Call Kit offers two install modes for alert rules. The default is "human installs": Claude drafts, a human pastes, and the kit stays fully read-only.

The opt-in alert-editor extension lets Claude create new rules after per-rule approval in the channel. It is additive only, so Claude may never modify, delete or silence an existing rule. Every write is logged to `lessons.md`, and the credential is noted in `STACK.md`.

Proposals themselves must be paste-ready for your alerting tool, as monitor JSON, Terraform, PromQL or UI steps, and never prose.